**Before I connect Google Calendar to Claude: how much can it see? Could it get into calendars I can't open myself?**

It can't. Your existing calendar permissions carry over to the Google Calendar connector, so Claude is able to search only the calendars that you can access.

The scope is set by your sign-in. You authenticate directly with your Google account, and Claude accesses data only from the account you connected. When you ask something, such as who is attending the budget review meeting, Claude retrieves the minimum information needed to answer that question.